**Needs permissions status on a GitHub organization**

**Needs permissions** on a GitHub organization's row at `claude.ai/admin-settings/source-control` means the GitHub App install, which Claude Tag relies on for repository access, is waiting on a GitHub organization owner. It appears in place of **Connected**. An owner clicks **Review permissions** and approves the install on github.com. Anyone who isn't an owner of the GitHub organization can click the **Not the GitHub owner? Send instructions** link on the same page, then click **Copy message** in the dialog that opens to copy a request for someone who is.